**Practical question: how does Anthropic's Founder's Playbook suggest using Claude to work through technical debt at launch?**

It recommends two steps. First, direct Claude Code to audit the MVP (minimum viable product) codebase and produce a prioritized list of structural weaknesses, test coverage gaps and refactoring candidates. Second, feed those findings to Claude and ask it to triage and sequence the remediation across your sprints. Anthropic's Founder's Playbook describes the sorting this way: what has to be fixed before the next release, what can wait a sprint or be handled in parallel with feature development, and what counts as acceptable ongoing debt given the company's current stage.